**Do chat tag filters have their own syntax quirks, or do they behave like project tag filters?**

They behave the same way. In Claude Platform's usage and cost analytics API (beta), chat and session tags (`claude_apps`) follow the project tag rules for request logs, for keys and values, and for parent organization keys. Values are case-sensitive and keys aren't, values on one key combine with OR, different keys combine with AND, and a request can filter by up to 20 tag values. A parent organization's key gets a `400` error for a tag filter or tag grouping.

A filter's value also lands in the URL and can show up in request logs. To avoid that, send `group_by[]=tags.claude_apps[cost_code]` within the grouping limits and read the rows for your value. The key, `cost_code`, still appears in the URL.